**"In Claude" sections of a CMEK guide, for EFS customers**

The parts headed "In Claude" in Anthropic's cloud guides for customer-managed encryption keys (CMEK) aren't for a customer who is creating a key for a platform under Enterprise Frontier Safeguards (EFS) on Claude Platform. The customer skips them, along with anything about the Claude Console, because the platform handles that work. Support is rerouted in the same way. Any instruction in the guide to contact Anthropic means contacting the platform.